Custom connectors using remote MCP (Model Context Protocol) can be built and hosted by anyone, but adding one to a Claude organization is restricted by role. On Team plans, only Owners and Primary Owners can add them. On Enterprise plans, the permitted group is Owners, Primary Owners, and people with a custom role that includes Manage access to Libraries.